`sessions.create()` starts each run of a conversational or Outcome agent in Claude Managed Agents. The runtime code loads the agent and environment IDs from config or env, then makes this call (Python form):

```python
sessions.create(agent=AGENT_ID, environment_id=ENV_ID, async_tools={"type": "enabled"}, resources=[...], vault_ids=[...])
```

It then opens the event stream, sends the kickoff, and loops until the terminal gate: `session.status_terminated`, or `session.status_idle` with any `stop_reason` other than `requires_action`. The session is viewable live at `https://platform.claude.com/workspaces/default/agents/sessions/{session.id}`, where the workspace slug replaces `default`.